A department chair is reviewing materials written for below-level readers and wants a list of warning signs. The English language arts (ELA) reference of Anthropic's `k12-lesson-differentiation` skill names five scaffolding failures for Claude to avoid:

- Substituting an easier text, passage or writing prompt, which removes grade-level engagement.
- Reducing the writing purpose, such as changing argument to summary or multi-paragraph to single sentence, when the standard requires the original form.
- Pre-filled graphic organizers that leave only a blank for the final answer.
- Telling students what the text is about before they read, which it calls comprehension-revealing prereading.
- Sentence starters that answer the task instead of structuring the student's own thinking.

These failures fall under rule R4, which requires that below-level scaffolds support thinking without revealing answers or substituting simplified content.